**Keeping a remote session export up to date**

An export of Claude Enterprise remote sessions stays current in two phases. Begin with one complete Claude Compliance API listing in the default order. Afterward, ask repeatedly for sessions whose transcripts have had activity since a chosen time, by sending `order_by=updated_at` with `updated_at.gte` (or `updated_at.gt`). The least recently active sessions come first, and some whose last activity fell shortly before that time may appear.

```bash
curl --fail-with-body -sS -G \
  "https://api.anthropic.com/v1/compliance/apps/sessions/remote" \
  -H "x-api-key: $ANTHROPIC_COMPLIANCE_ACCESS_KEY" \
  -H "anthropic-version: 2026-10-21" \
  --data-urlencode "order_by=updated_at" \
  --data-urlencode "updated_at.gte=2026-12-03T08:00:00Z" \
  --data-urlencode "limit=500"
```